**Code review: follow-up turn in a Claude Code self-hosted environment test**

The bash change under review tests a Claude Code self-hosted environment, the Team and Enterprise public beta in which cloud sessions run on a runner image we maintain. The submitted lines:

```bash
claude -p "$TURN1" --environment "$CLAUDE_TEST_ENVIRONMENT_ID" --output-format json < /dev/null
claude -p "$TURN2" --environment "$CLAUDE_TEST_ENVIRONMENT_ID" --output-format json < /dev/null
```

**1. The second call isn't a follow-up.** Each `--environment` dispatch creates a session, prints the session ID and link, and exits, so these lines produce two sessions. Capture the first call's `session_id` as `SESSION_ID`, post the second turn to it with `--cloud` and no `--environment`, and check the result:

```bash
followup_json=$(claude -p "$TURN2" --cloud "$SESSION_ID" --output-format json < /dev/null)
jq -e '.ok == true' <<<"$followup_json" >/dev/null
```

**2. No settings change is needed for targeting.** You asked whether `remote.defaultEnvironmentId` on the CI host could send the session elsewhere. The `--environment` flag takes precedence over that setting, so the test environment named in the command is the one used. The host does need Claude Code v2.1.224 or later for the flag.

**3. Nothing asserts on Claude's replies.** Claude Code's example test script prompts Claude to say an exact phrase, a sentinel, and looks for it in the reply captured by the runner's Stop hook. It uses `ok: custom tools are reachable` as `EXPECT1` and `ok: follow-up delivered` as `EXPECT2`. Please add the equivalent. Those `TURN1`/`TURN2` prompts and `EXPECT1`/`EXPECT2` values are meant to be swapped for checks that exercise our own setup. As this image adds a custom MCP tool, have one turn ask Claude to run it and assert on the tool's output.